**I assumed `workflow_run.status_running` fires once, right after creation. My Claude Managed Agents log shows a gap, and then a second one. Bug?**

Both are expected in Claude Managed Agents (beta) sessions with dynamic workflows turned on. The server sends `workflow_run.status_running` when the workflow run actually starts, and that can be a while after `workflow_run.created`. It sends the event again when a run that was paused at the budget resumes, which explains a repeat.

Two more cases break the one-shot assumption. A run resuming after an interrupt might not emit `workflow_run.status_running` at all. A run that is idle from the start might produce `workflow_run.status_idle` first. Match these events by their `workflow_run_id` and avoid hard-coding a fixed order.